AI Fluency for Scientists (beta), on Claude Academy, offers this prompt for making a figure that Claude built explorable, sent in the same chat:

```
Now make this figure more interactive, so that I can explore the data and not only look at it. Let me choose what is shown and what is compared, step or play through it, and click any point to see the values behind it.

Then give me one question about this data that I could only answer by playing with the figure.
```